**Allowed websites in a Claude Tag connect form**

**Allowed websites** lists the hosts that a Claude Tag credential may be sent to. A wildcard is accepted only as the leftmost label:

```text
*.example.com
```

That entry matches subdomains at any depth, but it doesn't match `example.com` itself. A lone `*` can't be entered, since every credential is limited to specific hosts. Letting Claude reach any host through Agent Proxy without a credential is handled by a separate option, Allow all hosts.